**What the setup component leaves in `data/`**

The setup component of a Claude Enterprise MCP tunnel on Docker Compose puts two items into the `data/` directory: its certificate authority (CA) and the proxy's server certificate. When `data/` already contains a CA, the component keeps it. Keep the directory across reruns, since it can hold a CA that is already on the tunnel, and run the component on the first host only. For research preview tunnels, these instructions apply on release 3.0.0 or later.